**Beginner question: when something fails in a session, how do I know whether the agent's background work survives?**

It depends on whether the failure is a stop. In a Claude Managed Agents (beta) session with async tools, the background work is the agent's scripts, which reach files, the network, and credentials through calls. After most stops, such as a refusal or a `billing_error` on the primary thread, scripts stay open.

Some errors aren't stops, and at those the server ends the thread's scripts and closes their calls. One example is a `session.error` that ends the turn because of a safety check by Anthropic. In a self-hosted sandbox, a worker can still run a closed call, so don't rely on a closed call to prevent an action there.